**My curl check to downloads.claude.ai printed nothing at all. No news is good news, right?**

Not here. A blank result from this Claude Code connectivity check means the connection failed:

```bash
curl -sI https://downloads.claude.ai/claude-code-releases/latest
```

A successful check shows a `200` status on its first line. The connection has also failed if the Claude Code installer reports `Could not resolve host` or a connection timeout.

There are three causes to check. A corporate firewall or proxy may be blocking `downloads.claude.ai`, the host that the installer downloads from. Regional network restrictions may apply, in which case try a VPN or an alternative network. There may also be a TLS/SSL issue, meaning a problem with the encrypted connection itself. In Windows PowerShell, run the check with `curl.exe` in place of `curl`.